**Changing the OAuth client or token endpoint of a vault credential**

Switching the OAuth client that refreshes an access token, or the URL where the refresh happens, forces Terraform to replace the credential. With the Anthropic Terraform provider, the `anthropic_beta_vault_credential` resource is destroyed and created again after either edit. The client is identified by `auth.mcp_oauth.refresh.client_id`, which can't be changed after the credential is created, and the URL is the sensitive `auth.mcp_oauth.refresh.token_endpoint`.

```terraform
# Inside auth.mcp_oauth.refresh; editing either line replaces the resource.
token_endpoint = "https://auth.example.com/token"
client_id      = "example_client_id"
```